A meeting-notes product calls Claude on Amazon Bedrock, and its team wants zero data retention (ZDR) for the account. One developer assumes that the usual route applies: type the AWS account ID into Anthropic's Verification Portal and run the setup.

That route creates a standard linked cloud account, an account you prove you administer so that Anthropic programs can apply there. For ZDR or Enterprise Frontier Safeguards (EFS) on Amazon Bedrock, the link starts from AWS instead, and the path depends on the goal:

- For EFS, follow the procedure "Enterprise Frontier Safeguards on Amazon Bedrock".
- For ZDR for your end customers, follow "Set up ZDR for your end customers".
- For ZDR for your company's own use, ask your Anthropic account team how to start.

The team therefore first settles whether the ZDR is for its customers or for itself.